The `stakeholder-summary` skill, part of the commercial-legal plugin in Anthropic's claude-for-legal repository, supplies business wording for two findings about third parties. "No IP indemnity" is rendered as "If someone sues us claiming this tool infringes their patent, the vendor isn't on the hook to defend us." The finding "Subprocessor list not disclosed" is rendered as "We don't know what other companies will have access to our data through them." Both entries are rows in the skill's table of legal findings and their business translations.